**Self-check quiz: predict what project tags will do**

Project tags are labels that a Claude Enterprise organization sets on claude.ai projects so that reports group usage and cost by them. Each has a tag key, such as `team`, and a value, such as `legal`. The Admin API that sets them is in beta. Answer each question before reading on.

**1. A Python script sends the request below, and the API refuses the `cost_code` value. What is `team` afterwards?**

```python
client.beta.organization.apps.projects.tags.update(
    project_id,
    tags={"cost_code": "CC-2075", "team": "people"},
)
```

It is whatever it was before. A single refused tag means that the request changes nothing.

**2. On Monday a script sends `tags={"team": None}`, and on Wednesday it restores `team`. Where does Tuesday's usage appear in a report grouped by `team`?**

It appears as untagged, and it stays that way. `None` (JSON `null`) removed the tag, and restoring it doesn't reach back over the gap.

**3. A colleague opens a project in the new projects experience, the kind that is one ongoing conversation where Claude coordinates related work. Can she find its ID without any API?**

Yes. The `chan_` ID sits in the claude.ai URL after `/project/` and ends before any question mark. Being able to open the project is all she needs.

**4. Every project in the organization has a `cost_code`. Is all spend now classified by project tags?**

No. Some usage occurs in no project. A project's tags also count only for usage inside that project, and only in some Claude products.